Every inference or resource request to Claude Platform on AWS has to say which workspace it is aimed at. Uploading through the Files API counts, as does calling the Messages API, the Models API or a Claude Managed Agents endpoint. A request to the Admin API can leave the workspace unnamed. The place where the workspace is stated is an HTTP header called `anthropic-workspace-id`.